For the most common open-ecosystem situation in MCP, one registration method was judged strictly better than Dynamic Client Registration, in which clients send their metadata to a registration endpoint. The same method was also seen as leaving room to grow, with later extensions able to improve support for attestations at the operating system level and for `jwks_uri` values. That method is the OAuth Client ID Metadata Document, which uses an HTTPS URL as the client identifier. The judgment comes from the Model Context Protocol proposal SEP-991, created on 2025-07-07.